**Q: If math-olympiad gives its parallel solvers the same prompt, don't they all start the problem the same way?**

They don't, because the starting angle differs. The solver prompt in the math-olympiad skill, from Anthropic's anthropics/claude-plugins-official repository, ends with a slot for one angle:

```
ANGLE: <insert one starting angle here>
```

The skill varies these angles across agents, with details in `references/solver_heuristics.md`:

- Work out small cases, testing past n=3.
- Look for an invariant or monovariant.
- Consider the extremal case.
- Try induction.
- Look for symmetries.
- Work backwards.
- Drop a condition to see where the claim becomes trivially false.
- Generalize, following the inventor's paradox, where more structure is sometimes easier.